A hackathon organizer has set up Anthropic's riv2025-long-horizon-coding-agent-demo, an autonomous agent that builds full-stack applications from GitHub issues, and wants it to build her own app idea instead of the default `canopy` project. The repository was built for the AWS re:Invent 2025 demo and is now archived and unmaintained, but its CLAUDE.md lays out four steps for a new project.

1. Create `prompts/{project-name}/BUILD_PLAN.md` with the full specification of the app.
2. Optionally add `EXAMPLE_TEST.txt`, `DEBUGGING_GUIDE.md` and `system_prompt.txt` to the same folder.
3. Rebuild and push the Docker image.
4. Launch the agent with the project's name:

```bash
make launch PROJECT_NAME={project-name}
```

The third step is required because prompts are baked into the image, so a new build plan reaches the agent only after the rebuild and push.